**I remember reading that prompt caching cut Notion's Claude costs by 90%. Is that right, and did speed or quality suffer?**

The 90% figure is right. Anthropic's case study reports that prompt caching with Claude reduced Notion's costs by 90%, and speed improved as well, with latency falling by up to 85%. On quality, the claim comes from Notion co-founder Simon Last, who said: "Prompt caching makes Notion AI faster and cheaper, all while maintaining quality." He added that this enables Notion to create a more responsive user experience for its customers.